**Security review: a settings-page link that attaches Claude to an account**

The change under review lets logged-in users add Sign in with Claude (beta) as a login method. Its traffic looks like this:

```text
GET /settings/add-claude

HTTP/1.1 307 Temporary Redirect
Location: AUTHORIZATION_URL
```

On callback, it stores the ID token's `sub` (the user's identifier for this app) on whichever account is logged in.

**Risk.** A browser can be tricked into the wrong account, for instance by an emailed sign-in link. Linking there would route the user's later sign-ins to that account.

**Required changes**

1. Replace the link with a `POST` form protected against cross-site request forgery by a session-tied token. Display the account's verified email address, and stop other sites from framing the form.
2. Include the account's ID in the form, and proceed only when it equals the account logged in to this browser's session. Save the session's account ID on the server beside `state`, `nonce` and the code verifier.
3. Answer the form with 302 or 303. Once the request is a form, a 307 passes its contents along. If the Content Security Policy has a `form-action` directive, list `https://auth.claude.com` in it.
4. Before exchanging the code, confirm that the saved account is still the one logged in. If it isn't, or nobody is logged in, send the browser to an error page and skip the exchange.
5. Don't look up by email in this flow. Store the `sub` on the saved account, or show an error when a different account already holds it.
6. Erase the saved account ID, `state`, `nonce` and code verifier after linking or showing an error, so that they can't be reused.